**Test plan: request builders for programmatic tool calling (Anthropic Go SDK)**

*Scope.* A service builds Claude API requests that use programmatic tool calling, in which a custom tool lists the code execution tool in its `AllowedCallers` field. The plan covers the two builders: one for the opening request, and one for the request that answers a pending call.

*Case 1: the pair is declared together.* Build an opening request that contains a tool with `AllowedCallers` set. Assert that the same `Tools` slice also holds this entry:

```go
{OfCodeExecutionTool20260120: &anthropic.CodeExecutionTool20260120Param{}},
```

Assert as well that the caller string is exactly `"code_execution_20260120"`.

*Case 2: the pending call is recognized.* Feed the handler a response whose content includes a `ToolUseBlock`. That is the form a pending programmatic call takes, so the handler must run the tool and trigger the follow-up builder.

*Case 3: the container travels forward.* Give the follow-up builder a response with a container id. The built request must set its container like this:

```go
next.Container = anthropic.MessageCreateParamsContainerUnion{
    OfString: anthropic.String(response.Container.ID),
}
```

This case matters because the Claude API rejects a follow-up request that lacks the container id. Note that `response.Container.ID` is `""` when a response has no container, so the fixture needs a real value.

*Case 4: the user message is pure.* Walk the blocks of the user message that answers the call, and fail on anything other than `tool_result`. Add a negative fixture in which a shared helper appends a text block such as "Please continue." The message must hold only `tool_result` blocks, so the test should catch text and every other block type.